**A retry loop with no exit**

A worker at a solar-panel monitoring firm has been retrying the same proof request for hours. Someone typed a position by hand while testing, and the code retries every not-found reply forever.

On the Compliance API, `GET /v1/compliance/transparency_log/inclusion` returns `404` when the latest published checkpoint (the signed statement of the log's contents) does not cover the supplied position. This endpoint belongs to the Access Transparency transparency log, in beta for eligible customers. For an index read off an event that the Activity Feed served, the condition is transient: a covering checkpoint is published shortly, so a retry after a short delay is correct. Any other uncovered position, such as an index the feed never served, gets the identical `404` with no promise of ever being covered. Since the response does not distinguish the cases, the worker should retry only indexes taken from served events.